Staff at a regional museum keep asking the operations manager the same kinds of questions in Zoom chat. Her developer suggests a bot that replies in ordinary language and follows a conversation over several messages, and he looks for an official example to start from.

Zoom publishes `zoom-chatbot-claude-sample` at https://github.com/zoom/zoom-chatbot-claude-sample. It is an AI-powered Team Chat chatbot that uses Anthropic's Claude for natural language responses. Its features are Claude API integration, conversation history tracking, streaming responses (which are optional) and context management. The Team Chat samples reference in the Zoom plugin for Claude, kept in Anthropic's `knowledge-work-plugins` repository, rates this Node.js sample Intermediate, lists it as best for the LLM integration pattern, and recommends it for building AI assistants. History tracking is the feature that addresses the museum's need for multi-message conversations.